To cost a question that was declined and then answered elsewhere, a home-brewing helper on the Claude API writes two log rows and joins them later by timestamp. The developer is switching to server-side fallback and asks whether that join is still needed.

Fallback means retrying a refused request on another model. With Claude Platform's server-side fallback, a single response reports each attempt made for the request, so the attempts can be read from one place.

Pricing still works per attempt. A billed refusal costs the refusing model's prices, and the retry is a separate charge at the fallback model's prices, added on top. No field says whether the refusal was billed; that follows from its category and from whether the model produced output. Server-side fallback also applies fallback credit, billing already cached content at the read price.